Samir, a data engineer at a physiotherapy chain, asks Claude Code in his terminal to publish a summary of a migration as an artifact for his team. Claude can't publish it. Thinking this is a defect, he tries to report it with `/bug`, then with `/feedback`, and neither command is available.

Both results come from the HIPAA configuration on his organization's Claude Enterprise plan, the setting for organizations that handle protected health information under a Business Associate Agreement with Anthropic. With it applied, in the unified or the earlier version, artifact publishing is off, so Claude can't publish an artifact. Feedback submission is off as well, which is why `/feedback` and `/bug` are unavailable.

Samir's installation is behaving as configured, and his IT administrator can confirm that the configuration is applied.